**Q: My batch script logs "success" whenever the Claude API call returns without raising. Is that a safe definition of success?**

Not entirely. Some Claude models have safety classifiers that can decline a request, which Claude Platform calls a classifier refusal. The decline is delivered as a normal response and not as an error. Your call returns, nothing is raised, and your script records a success for a request that was in fact refused.

Exception handling still matters for real errors, but it won't see these declines. Add a step that examines each returned response for a refusal before you count the item as done or pass the output downstream. This applies when you use one of the models that has such classifiers; only some models do.